Conditional Access device and token-protection policies can be satisfied in Claude Desktop on 3P by signing Foundry users in to Entra ID through the OS identity broker. Windows devices use Web Account Manager for this and macOS devices use Company Portal, while Linux devices cannot use the flow at all. After adding the required redirect URIs to the Entra ID application registration, set `inferenceFoundryAuthFlow` to `broker`.